The user is asked which architecture they prefer when building a feature with Anthropic's Feature Development Plugin. Before that question, the workflow has Claude go through every approach from the `code-architect` design agents, judge which suits the task, and lay out the trade-offs with a recommendation. The README's OAuth example gives pros and cons for three approaches and recommends Approach 3, Pragmatic Balance. This happens in Phase 4, Architecture Design, of `/feature-dev`.